**Storing content directly versus storing an ID**

`{"content": chunk}` is the dictionary that the RAG (retrieval-augmented generation) example in the Claude Academy course "Claude with Google Cloud's Vertex AI" attaches to each embedding, the numerical vector for a text chunk. It places the chunk's text directly with the vector, a choice made for simplicity. Some other RAG implementations store only an ID with each embedding, and that ID points back to the original text. The Python example uses the course's custom `VectorIndex` class:

```python
store = VectorIndex()
store.add_vector(embedding, {"content": chunk})
```